**Two small prompt lines for cleaner contract summaries**

*Two worries before I ship: a "Here is your summary" intro landing in my output, and fields the contract simply doesn't cover. How do people handle those?*

Both are handled with plain instructions in the prompt. The sublease prompt in Anthropic's legal summarization guide, written for Claude Opus 5.6, includes this line just before the agreement text:

```text
If any information is not explicitly stated in the document, note it as "Not specified". Do not preamble.
```

The first sentence gives Claude a fixed value to write when a requested detail, such as a security deposit, does not explicitly appear in the agreement. The second tells Claude to skip introductory remarks and begin with the summary itself.